After each quarterly key swap, a laundromat-payments company ends up with old and new Claude keys under similar names. The release engineer wants her script to switch off the old key and label it as retired, then show what is still live.

The Admin API handles both under `client.organization.api_keys` in Python. A single `update` call can set `status` and `name` together:

```python
client = anthropic.Anthropic()

api_key = client.organization.api_keys.update(
    "apikey_01Rj2N8SVvo6BePZj99NhmiT", status="inactive", name="retired-q1"
)
print(api_key.id, api_key.name, api_key.status)

for key in client.organization.api_keys.list(
    limit=10, status="active", workspace_id="wrkspc_01JwQvzr7rXLA5AGx3HKfFUJ"
):
    print(f"{key.id}: {key.name} ({key.status})")
```

`list` filters by `status` and by `workspace_id`. The workspace filter never returns keys scoped to the organization, even though those can work in several workspaces. To include them in the check, she runs the list again without `workspace_id`.